Four results end outcome evaluation in the Claude Managed Agents beta: `satisfied`, `max_iterations_reached`, `failed` and `interrupted`. A fifth, `needs_revision`, means that a further evaluation cycle is coming. An outcome here is what the agent has been given to work toward, and these results are reported by the span event `span.outcome_evaluation_end` when a cycle completes. A client waiting for the final verdict keeps listening after `needs_revision` and treats the other four as terminal.